A freelance travel writer was deciding in May 2024 whether to put Claude on her iPhone. She already used it at her desk and wanted to know what people who had tried the phone version found it good for.

Anthropic's May 1, 2024 announcement of the Claude iOS app passed along what early testers had said. They reported that the app was exceptional for three things: brainstorming ideas on the go, getting quick answers to questions, and analyzing scenes and images from the real world. These were testers' reports as relayed by Anthropic. All three fit her days on the road, whether she was thinking up story angles on a train, checking a quick question or photographing a street scene. The app was free to download from the Apple App Store.